Coinbase's customer support chatbot is an agentic system built with Claude. It uses Claude for three jobs, which are query rephrasing, response generation, and output styling, and it has robust financial compliance guardrails. According to Anthropic's case study on Coinbase, the chatbot has increased automation, resolving more inquiries without human intervention.